The pull request review crew in claude-quickstarts runs in auto mode, a permission mode in which commands are checked. The check can take place on the server or through Claude Code's own classifier. Where Claude Code uses its own classifier, those requests are billed. They count toward the cost of the crew's comment and toward the caps, so a step can reach its limit sooner.